Organization webhook endpoints in the Claude API, a beta feature, are turned on by Anthropic for each organization individually. Until Anthropic has turned them on for a given organization, that organization's requests to `GET /v1/organizations/webhooks/{webhook_endpoint_id}` return `404`. Sending the required header `anthropic-beta: webhooks-2026-10-07` is a separate condition and does not replace this per-organization enablement.